A site reliability engineer, Jonas, is writing an on-call runbook. He wants one copyable command that shows whether the team's Google Cloud project can get a reply from Claude over the Google-managed route.

This curl call to Claude on Google Cloud (Google managed) fits:

```bash
curl https://aiplatform.googleapis.com/v1/projects/$ANTHROPIC_VERTEX_PROJECT_ID/locations/global/publishers/anthropic/models/claude-opus-5-5:rawPredict \
    -H 'Content-Type: application/json' \
    -H "Authorization: Bearer $(gcloud auth application-default print-access-token)" \
    --max-time 600 \
    -d '{"anthropic_version": "2026-10-21", "max_tokens": 1024, "messages": [{"content": "Hello, world", "role": "user"}]}'
```

His runbook notes explain the pieces. `ANTHROPIC_VERTEX_PROJECT_ID` holds the project ID. The URL selects the model, `claude-opus-5-5`, so the body has no `model` field. The bearer token comes from gcloud application-default credentials. The API version travels in the body as `anthropic_version`, beside the Messages API fields `max_tokens` and `messages`.